`adspirer-social-campaign-launch` is the skill in the Adspirer Social Ads plugin for Claude that plans and creates Meta and TikTok campaigns through Adspirer. It is meant for new paid-social campaign builds. The listing describes those builds as coming "with approved budgets, targeting, creative, paused creation, and readback," so a campaign it creates begins in a paused state.